A professor is signing a recommendation letter and worries that her signature will overlap her typed name or sit too far from the closing line. She wants to see the page before she downloads anything.

Checking the result is a built-in step of `/pdf-viewer:sign`, the signing command of the PDF Viewer plugin in Anthropic's anthropics/knowledge-work-plugins repository. After the signature image has been placed, the command tells Claude to follow with `get_screenshot` of that page and to show the result to the user.

If the professor sees that the image covers her name, it can be moved. The command has Claude adjust the position with `update_annotations`, which applies because the signature was added as an image annotation. The order is to place the image, take the screenshot, show it, and adjust only if needed.